How is a weather tool's temperature unit limited to two choices, with Fahrenheit as the default and a short explanation attached? In the Anthropic TypeScript SDK, one chained Zod expression covers all three:

```typescript
unit: z.enum(["celsius", "fahrenheit"]).default("fahrenheit").describe("Temperature unit")
```

That line sits in the `z.object({...})` passed as `inputSchema` to `betaZodTool()`, the helper for building Zod-validated tools that the beta tool runner runs on Claude's behalf. It works with Zod version 3.25.0 and up.